Setting a budget, setting a bid and adding a negative keyword (a search term an advertiser wants its ads excluded from) are three changes that can be made from Claude through Windsor.ai. For negative keywords, the platform named is Google Ads. These capabilities are claimed in the marketplace listing of the plugin that provides them, Windsor.ai for Paid Media.